**Q: Two lookups: exact fields for Claude Platform usage and cost reports, and working code for cost optimization. Where?**

For the fields, open the Usage and Cost Analytics API docs and follow their links to the API reference pages. Those reference pages carry the full parameter and response schemas for usage and cost reports.

For working code, Anthropic publishes the cookbook "Cost optimization on the Claude API", a runnable end-to-end worked example of the workflow:

```
https://platform.claude.com/cookbook/cost-optimization-cost-optimization
```

Both are fetched when you need the full schemas or write-up. One caution applies to the cookbook: its client-side prune recipes do not account for preserved thinking, so check Anthropic's Preserved thinking page before adopting a lever that edits history, `system` or `tools`.